**Q: Help! I pushed `forceLoginOrgUUID` in our Claude Desktop policy this morning and now nobody can use the app. What happened?**

Compare the deployed value with your claude.ai organization ID in claude.ai admin settings. That key limits which organizations may sign in to Claude Desktop, so when it holds an ID other than your organization's, your people can't use the app. The only ones unaffected are those who also belong to the organization that the ID identifies. Recovery takes two steps: deploy the policy again with the correct ID, then have everyone restart Claude Desktop. For later rollouts, check the value before it goes out to devices.